MCP is how Claude Code, Anthropic's agentic coding tool, connects to a team's existing systems, according to the page for Anthropic's "Claude Code: Foundations" webinar. The examples it names are Jira, GitHub and internal databases. The webinar lists these connections under the topic of scaling from one agent to a fleet.